**A conversation about multi-user authentication in Claude Managed Agents**

*Two engineers are planning a scheduling assistant built on Claude Managed Agents, which is in beta.*

**Priya:** Each customer connects their own third-party accounts. Do we have to build a token database and send tokens with every call?

**Tomas:** No. Managed Agents has vaults and credentials for that. We register a credential once, then reference it by ID when we create a session. We run no secret store of our own, and we keep track of which end user the agent acted on behalf of.

**Priya:** What exactly is a vault?

**Tomas:** The collection of credentials for one end user. In Python it looks like this:

```python
vault = client.beta.vaults.create(
    display_name="Alice",
    metadata={"external_user_id": "usr_abc123"},
)
print(vault.id)  # "vlt_01ABC..."
```

The `metadata` is optional, and it lets us map the vault back to our own user record. The response is the whole vault record, with `type` set to `"vault"`, plus `id`, `display_name`, `metadata`, `created_at`, `updated_at` and `archived_at`.

**Priya:** Then does every customer need a separate agent?

**Tomas:** The vault reference is a per-session parameter, so no. We manage the product through the `agent` resource and the users through `session` resources.

**Priya:** Is Alice's vault tied to the API key that created it?

**Tomas:** It is scoped to the workspace. Any API key with workspace access can reference her vault and its credentials at session creation.

**Priya:** And when she disconnects one service, or closes her account?

**Tomas:** Deletion is how access gets revoked. We delete the single credential in the first case and the vault in the second.